Twelve summer interns were invited to an accounting firm's Claude Enterprise (claude.ai) organization, and five never replied. Now a permanent hire needs access, and the developer who maintains the firm's provisioning script finds no room left, although fewer people are active than the firm paid for.

Unanswered invitations explain the gap. When the organization's plan draws members from a finite pool of purchased seats, a pending invite occupies a seat before anyone accepts it. A seat goes back to the pool in three ways: the invite is withdrawn, the invite expires, or the member is removed later.

Rather than wait for expiry, the script can list invites with `GET /v1/organizations/invites`, pick the stale ones still `pending`, and withdraw each through the Admin API with `DELETE /v1/organizations/invites/{invite_id}`. Listing needs `read:members`, and withdrawing needs `write:members`.